Did AI help at this step of the work, or did it undermine the work? A creator can answer that only with standards set at the level of individual steps. Claude Academy's "AI Fluency for Creative Work" course places such step-level standards in the Process layer of a creative practice, one of three layers together with Product and Performance. The course covers them in its lesson on Description and Discernment.